**From a one-line request to a tested template**

Asking Claude to "convert report.pdf to markdown" is enough to get the job done. What that line lacks is any direction on formatting, structure or output requirements, and a tested set of instructions covering those points would probably produce a much better result. Consistency and quality are the reasons an MCP server author packages such instructions even when users could manage alone. The package, carefully developed and tested by the author, is an MCP server prompt.